**Half-to-even rounding in Claude API image resizing**

Half-to-even rounding sends a value that sits exactly between two integers to whichever one is even. The Claude API rounds this way when it works out the dimensions of a resized image, and Python's built-in `round()` behaves the same.

```python
round(818.5)  # 818
round(819.5)  # 820
```

A size predictor written in Python with `round()` already matches the API on these ties. A version translated into another programming language has to reproduce the same tie rule.